`ANTHROPIC_BASE_URL` is the environment variable that gives the Anthropic Python SDK a custom base URL, as an alternative to the `base_url` argument of `Anthropic`. A proxy is configured on a `DefaultHttpxClient` that you pass as `http_client`. The example sets both in code.

```python
from anthropic import Anthropic, DefaultHttpxClient

client = Anthropic(
    # Or use the `ANTHROPIC_BASE_URL` env var
    base_url="http://my.test.server.example.com:8083",
    http_client=DefaultHttpxClient(
        proxy="http://my.test.proxy.example.com",
    ),
)
```

One interaction deserves attention: when `DefaultHttpxClient` receives `proxy` and `transport` together, the proxy carries the requests and the transport goes unused.